Intuit's tax engine codifies more than 100,000 pages, among them descriptions and interpretations of the tax code. It also codifies more than 15,000 federal and state tax forms for individual and business tax filers in the U.S. These figures appear in Anthropic's Intuit case study, which describes Intuit combining the engine with Claude to explain taxes to TurboTax customers.